A news aggregator tags articles with Claude around the clock through its direct Anthropic account. The operations lead is moving to AWS billing and has penciled in a midnight maintenance window to flip everything at once.

The window is unnecessary. The organization created by signing up for Claude Platform on AWS is independent of the aggregator's existing Anthropic organization, and the two can serve traffic side by side. The team might move headline tagging first, then topic summaries, and continue at its own pace until every workload runs on the new organization.

Finance should expect separate billing while both are active. The existing organization continues with the billing it has now, and usage on the new organization is billed through AWS Marketplace.